Only high-level financial metrics, read from the prose of a company's 10-K filing, are collected during company research; detailed financial extraction is left out. The remaining items are regulatory considerations, industry trends and growth drivers, competitive landscape and market share, management track records, customer segments and case studies, products and pricing, revenue size and growth trajectory where available, and the founding date, headquarters and employee count. This scope is set for Task 1 (Company Research) of the initiating-coverage skill in Anthropic's GitHub repository anthropics/financial-services.